Two color systems operate side by side in a Leveraged Buyout (LBO) workbook. Font colors (blue, black, purple, green) separate inputs from formulas and links, so an input is identified by its blue font, with the cell's fill mattering less. Fill colors are kept minimal: "3 blues + 1 grey + white", without greens, yellows, reds or multiple accents, except where a template brings colors of its own. The stated rationale is that "A professional LBO model uses restraint." These rules come from lbo-model, a skill in Anthropic's GitHub repository anthropics/financial-services.